Sam, a QA engineer, is testing the part of an admin tool that cancels pending organization invitations. He wants a realistic stub of the success reply so that the tests never remove a real invitation.

For the Claude API's Delete Invite endpoint, `DELETE /v1/organizations/invites/{invite_id}`, an example HTTP 200 response looks like this:

```json
{
  "id": "invite_015gWxCN9Hfg2QhZwTK7Mdeu",
  "invite_id": "invite_015gWxCN9Hfg2QhZwTK7Mdeu",
  "type": "invite_deleted"
}
```

Sam can use that body as his fixture with status 200. If he swaps in another ID, he should change `id` and `invite_id` together, since the two always match, and leave `type` as `"invite_deleted"`, which is its fixed value for Invites. His assertions should read `invite_id`, because `id` is deprecated.